**`expires_at` on an `mcp_oauth` vault credential**

`expires_at` states when the `access_token` of an `mcp_oauth` credential expires. An `mcp_oauth` credential holds an OAuth access token for an MCP (Model Context Protocol) server and is created with the Claude API's beta endpoint `POST /v1/vaults/{vault_id}/credentials`. The field is optional and may be null. When you give a value, it is an RFC 3339 date-time, and it must be in the future.

```json
{
  "auth": {
    "type": "mcp_oauth",
    "access_token": "YOUR_ACCESS_TOKEN",
    "mcp_server_url": "https://mcp.example.com",
    "expires_at": "2035-01-01T00:00:00Z"
  }
}
```